The typical meeting recap on Claude Platform works simply: end customers hold a meeting and get back a summary of it. Between the two classifications for offerings built on Claude, promptable and non-promptable, this product is non-promptable, and the stated reason is limited instructions. The classification holds if the developer alone writes the instructions and end customers can neither add to them nor change them. Open-ended output obtained through custom instructions, prompted edits, or a chat makes the recap promptable.